**Q: What's in the summary at the top of a `k12-lesson-plan-creation` science plan?**

That first section is called "At a glance," and Anthropic's `k12-lesson-plan-creation` skill puts four things in it. The standard appears verbatim in a `special` callout. A one-line lesson arc names the phases with their minutes, so the shape of the period is visible before any detail. The anchoring phenomenon, the observable event students work to explain, is given as a title or brief description, or it carries a [suggested] flag. Last comes a materials list that names each item plainly, for example "Data-recording cards."